**Notebooks versus runnable apps in Anthropic's example repositories**

The format of an example determines which of two Anthropic repositories holds it. Runnable apps belong in anthropics/claude-quickstarts, while anthropics/claude-cookbooks keeps notebook demos, among them `sre_incident_responder.ipynb`, a Claude Managed Agents notebook that puts an agent on the on-call path. One example was relocated on exactly these grounds: because it is an app you run and not a notebook, Sentry × Claude Managed Agents went from claude-cookbooks to claude-quickstarts.